Two colleagues added checks to the same Claude Agent SDK app. One check approves edits inside the project folder, and the other refuses edits to generated files. An edit to a generated file inside the project folder gets refused, and the first colleague wonders why his approval didn't win.

Both checks are `PreToolUse` hooks, callbacks that run on a tool call request and return a `permissionDecision` inside `hookSpecificOutput`. When multiple `PreToolUse` hooks return different decisions, the SDK resolves them by a fixed priority: `deny` takes priority over `defer`, which takes priority over `ask`, which takes priority over `allow`. His `allow` ranks lowest, so her `deny` decided the outcome. An `ask` or a `defer` from another hook would also have outranked his `allow`. To let such an edit through, they need to change the condition in the hook that denies it.